`content` is a required string argument of `anthropic_beta_bedrock_memory`, the Anthropic Terraform provider's resource for a text document at a path inside a memory store. It carries the memory's text, encoded as UTF-8, and its maximum size is 100 kB (102,400 bytes). Because the argument is required, an empty memory is created by passing the empty string, `""`.